**A mistyped query parameter on a plugin request**

Misspelling a query parameter is not silently ignored by the Claude Enterprise Plugins API; the request is rejected. So is bad input, an operation unsuited to that plugin or marketplace, and a call from another organization type (`this endpoint is not supported for this organization type`). Without the `ce-plugins-2026-09-01` beta, a request is also rejected for conflicting betas, an unknown or inaccessible beta, or an absent or invalid `anthropic-version`. Each of these rejections carries status `400`.